**Q: Quick list of the MCP design principles?**

The Model Context Protocol (MCP) has eight design principles, which guide how protocol proposals are evaluated and how the protocol evolves. Each one is phrased as a preference for one value over another:

1. Convergence over choice
2. Composability over specificity
3. Interoperability over optimization
4. Stability over velocity
5. Capability over compensation
6. Demonstration over deliberation
7. Pragmatism over purity
8. Standardization over innovation

The numbering here doesn't indicate priority. When two of these principles conflict, they are weighed against each other and not ranked. All eight apply to Specification Enhancement Proposals (SEPs) and to MCP extensions.